**Field guide: five traits of AI-generated design, as listed in the frontend-design skill**

For calibration, the frontend-design skill in anthropics/claude-plugins-official tells Claude that AI-generated design "right now clusters around some traits." It names five.

**Cream and clay.** The background is warm cream near #F4F1EA, the display type is a high-contrast serif, and the accent is terracotta or warm clay, often near #D97757. That value is Anthropic's own Claude-interaction accent, so on a user's brief it reads as a tell, a sign of generated work.

**Near-black with one bright accent.** The single accent is acid-green or vermilion.

**Broadsheet.** Hairline rules, zero border-radius and dense newspaper-like columns define the layout.

**The SaaS-card kit.** Content is chopped into identical rounded cards. One border-radius is applied to everything regardless of hierarchy, each card sits on the same soft grey shadow, `rgba(0,0,0,.1)`, and gradient washes serve as decoration.

**Template chrome.** These details turn up whatever the subject:
- a tracked-out ALL-CAPS eyebrow label above every heading
- meta strings joined with middle dots ('A · B · C')
- labels built as 'WORD — fragment' with a spaced em dash
- tinted near-black (#0B0B0B, #111) standing in for black
- a monospace face for small data labels
- a '→' appended to link and button text

None of the five is banned. The skill calls all of them legitimate for some briefs, and objects that they are defaults rather than choices. Two rules follow. A brief that pins down a visual direction is followed exactly, because its own words always win, including when it asks for one of these looks. A brief that leaves an axis free should not have that freedom spent on one of these defaults.